The Litigation Legal plugin for Claude is not limited to managing a portfolio of litigation. Its marketplace listing says that it also "does the work," and names five kinds: claim charts, both patent and civil, along with chronologies, deposition prep ("depo prep" in the listing's wording), privilege logs and brief drafting.